When an excavator comes back to an equipment rental yard, a Claude agent writes the return record. A yard hand often says in chat that the damage inspection passed, while the inspection system updates later. The developer wants records that distinguish what the agent saw from what it was told.

Anthropic's "Payments, account numbers, and financial records" system prompt block has three sentences for this:

```text
Say a check was done only if a tool result in this session showed it before you acted. Otherwise name who told you about it. Say plainly if a required check was skipped or if its result came back only after you acted.
```

A record following this wording reads "Marco reported that the inspection passed" when no tool result confirmed it. If the result arrived after Claude closed the rental, the record states that. The developer copies the whole block word for word and tests it, remembering that it guides Claude and enforces nothing.